Claude for Excel can connect through a third-party platform: Amazon Bedrock, Google Cloud Vertex AI, Microsoft Foundry, or an LLM gateway. In that setup, the available models come from that platform and from the admin's configuration instead of the Claude.ai model access settings. An admin whose organization routes AI traffic this way can deploy the add-in without individual Claude accounts.